**Q: My understanding is that Canopy is meant to flag a comment once someone changes its text. Is that in the build plan?**

It is. The comments scenario in prompts/canopy/BUILD_PLAN.md, found in the archived anthropics/riv2025-long-horizon-coding-agent-demo repository, edits a comment and verifies that an "edited" indicator appears. Comments in Canopy must also display a timestamp when added and render markdown formatting correctly. The same scenario checks the Activity tab in an issue's detail panel, which has to log the issue's creation, status changes and assignee changes. It ends by switching to a History tab, if that tab is separate, and confirming that all changes are listed chronologically.